**After we switched CI to a different federation profile, every Terraform command stops with "Cannot tell whether the resource exists". Should I remove those resources from state?**

Leave them there. The Anthropic Terraform provider raises an error like that on the Claude API when Terraform already manages service accounts, workspace service accounts or federation resources and the credential lacks `org:admin` access. The API answers "not found" to such a federation profile or login, so Terraform can't tell whether the resources still exist. `terraform plan`, `terraform apply` and `terraform destroy` all stop and keep the resources in state.

Give the provider block that manages those resources a credential with the `org:admin` scope, making sure that its user or service account has the admin organization role. Then run the command again.